**Is 2025 usage available for a year-over-year chart?**

Not through Claude's beta Usage and Cost Analytics API. A query there cannot begin before January 1, 2026, and a rolling rule also applies, under which the first moment requested has to be no more than 456 days in the past. That first moment is counted in the results, and it is written in RFC 3339 form with a UTC offset, for example `2026-09-01T00:00:00Z`. The parameter that carries it is `starting_at`.